**`stop_sequences=["</summary>"]` for clean summaries**

`stop_sequences=["</summary>"]` is one half of the technique that the Claude Cookbook summarization guide uses to get a clean summary from `claude-sonnet-5-5` in Python. The prompt asks Claude to wrap the entire summary in `<summary></summary>` tags, and the stop sequence trims the closing tag. A string split then removes everything up to and including the opening tag. Here `get_text` is the guide's helper that returns the reply's text.

```python
response = client.messages.create(
    model="claude-sonnet-5-5",
    max_tokens=8192,
    messages=[{"role": "user", "content": prompt}],
    stop_sequences=["</summary>"],
)
summary = get_text(response).split("<summary>", 1)[-1].strip()
```